**`mcp-publisher login http google-kms`**

This command performs HTTP authentication to the official MCP Registry (in preview) with an Ed25519 key in Google KMS, identified by its key-version path in `--resource`:

```bash
mcp-publisher login http google-kms --domain="${MY_DOMAIN}" --resource="projects/${MY_PROJECT}/locations/global/keyRings/${MY_KEYRING}/cryptoKeys/${MY_KEY_NAME}/cryptoKeyVersions/1"
```

The first run shows the public key as an "Expected proof record", `v=MCPv1; k=ed25519; p=${PUBLIC_KEY}`. Copy it into `./mcp-registry-auth`, host that file at `/.well-known/mcp-registry-auth` on the domain, and run the command a second time to log in. Application Default Credentials, enabled with `gcloud auth application-default login`, allow the tool to sign.